**When a user OAuth token or Console session may be needed to update a service account**

Giving a service account, a named non-human identity in an organization, the org-level admin role may call for an interactive credential: a user OAuth token or a Console session. Resending the admin value for an account that is already an admin counts too. To edit only the description of such an account, leave the role field out, which keeps the role as it is. This concerns sending `organization_role` as `admin` to the Claude API's beta Update Service Account endpoint.